**Q: Saw the phrase "voodoo constants" in advice about writing Agent Skills for Claude. What does it mean?**

It refers to values in a Skill's code and scripts that have no justification. A limit, threshold or count with no stated reason is one. Anthropic's pre-sharing checklist says an effective Agent Skill has none, meaning all values are justified. Compare these two Python lines:

```python
PAGE = 0

PAGE = 0  # index of the first page, the only page this form has
```

The first leaves the choice unexplained, and the second gives the reason. Before sharing a Skill, go through every bundled script and make sure each value has a justification.